Questions about what is happening right now, whether the weather itself, its impacts, alerts in effect or air quality, match a group of tools whose names start with `xweather_get_current_`. Weather maps to `xweather_get_current_weather`, impacts to `xweather_get_current_weather_impacts`, alerts to `xweather_get_current_active_weather_alerts`, and air quality to `xweather_get_current_airquality`. These are among the current-conditions tools of the Vaisala Xweather plugin, listed in the Claude marketplace on claude.com.